**Why most On-Call Kit weather firings end after two reads**

A routine can fire often and still do little if something checks first whether work is due. In the On-Call Kit (anthropics/oncall-kit), most scheduled firings of the weather skill stop after two reads for that reason. The routine template's placeholder target gaps are 10 minutes while a page-severity incident is open and 60 minutes when things are quiet. The step that applies those gaps and decides whether a firing proceeds is the cadence guard, which is Phase 0 of the weather skill.